**Turning response blocks into request blocks**

*Total beginner here. Claude answered my first message, and now I want a follow-up that includes that answer. How do I get the reply into my `List<MessageParam>` in C#?*

Add it as an assistant turn, which is the entry in the conversation that holds what Claude said. In the Anthropic C# SDK that entry is an `AssistantMessageParam`. A response's `Content` is a set of blocks, and each block has a `Json` property. Pass that `Json` to the `ContentBlockParam` constructor to build the matching request block, and collect the results into a list:

```csharp
messages.Add(new AssistantMessageParam { Content = first.Content.Select(b => new ContentBlockParam(b.Json)).ToList() });
```

In this line `first` is the result of your earlier `client.Messages.Create` call, and `Select` comes from `System.Linq`. After it, add your follow-up as a `UserMessageParam` and send the list again.